**Reading an image from a pipe or device in Claude Code**

A pipe or a device can send data without ending. When Claude tries to read such a path as an image, Claude Code cuts the read off after more than 128 MB has come through, the same amount that caps image files. The fix is to give Claude the path of a regular image file. The Read tool reports this case with a message that opens `Cannot read this as an image`, which differs from the `File is too large to read as an image` error for oversized regular files.